**Q: My data-analysis agent on Claude Managed Agents pulls in a few libraries at the start of each session. Does that force me onto `unrestricted` networking?**

No. Stay on `limited` and set `allow_package_managers: true` in the environment's networking settings. That flag is the allowance for jobs that install packages, and a `limited` environment needs it for that work.

It is one of several separate allowances, so it covers package installs and leaves the rest to you. Declared MCP servers need `allow_mcp_servers: true` or their domains in `allowed_hosts`, and enabled web tools need their sites in `allowed_hosts`. Save `unrestricted` for agents that must reach hosts you can't list in advance. Installing libraries isn't a reason to use it.